A part-time bookkeeper for a pet supplies retailer gets the same questions from the owner every Friday. How much did we sell? What did the typical order come to? How much revenue did the emails bring in? He would like to ask these in a conversation rather than assemble the answers by hand.

According to its listing in the Claude marketplace, the Windsor.ai for E-commerce plugin lets users put such questions to Claude. The listing names the topics: sales, orders, average order value, top products, stock, Amazon sales by ASIN (Amazon's product identifier), Google Merchant Center product issues and Klaviyo revenue. The owner's three questions match sales, average order value and Klaviyo revenue. If the owner also asks which items sell best or what is left on the shelf, top products and stock are on the same list.